Raw recording is one of two recording modes in the Zoom plugin's Meeting SDK Bot (Linux) guide, the other being cloud recording. It combines `StartRawRecording()` with the raw audio and video delegates, and it uses the `zoom-meeting-sdk` (Linux) skill. The guide says to choose it when the bot must process or persist media itself, for example when the bot writes its own audio and video files.